**Q: What do I need to set up for the corporate-legal plugin to post to Slack or read from our data room, and what happens if I skip it?**

Several features of Anthropic's Corporate Counsel Plugin (`corporate-legal`, in claude-for-legal) reference Slack, Google Drive, SharePoint, Box, Intralinks or Datasite integrations. The prerequisites in its README say that these require MCP servers configured in your environment and are "not bundled with the plugin." You configure the servers in `.mcp.json` at the repo or user level. Skills and agents detect what is available at runtime and adjust their behavior. Without the servers, the plugin falls back to file output: drafts are written locally rather than posted to a channel, and tracker files are written to disk rather than read from a connected repository.